Noor maintains an MCP server for a logistics company's shipment tools. Customers keep asking her for ready-made skills that go with those tools, and so far she has posted them on a wiki for people to copy by hand.

Her server can deliver them to Claude Code itself through Skills over MCP, which lets a server provide skills alongside its tools. To serve skills from a server she builds, Noor implements the Skills extension, an extension to MCP that defines how servers list and deliver skills. It is described at https://modelcontextprotocol.io/extensions/skills/overview.

This works whether customers reach her server as a claude.ai connector, add it themselves, or get it from a plugin. They need Claude Code v2.1.331 or later, or v2.1.347 or later for skills from claude.ai connectors.